After Claude asks for a tool, a Go program has three jobs: find out which tool, read the arguments, and package the answer. In the Anthropic Go SDK, a switch on `block.Name` settles the first. For the second, `variant` (the block as an `anthropic.ToolUseBlock`) exposes raw JSON that is decoded into a struct named `input`:

```go
err := json.Unmarshal([]byte(variant.JSON.Input.Raw()), &input)
```

The third takes the block's ID and the marshaled output bytes `b`, and passes them to `anthropic.NewToolResultBlock`:

```go
result := anthropic.NewToolResultBlock(block.ID, string(b), false)
```